**Working backward: identifying the platform from a C# codebase**

An unfamiliar .NET repository that calls Claude through a cloud platform reveals its target through identifiers. The Anthropic C# SDK delivers these platforms in separate NuGet packages, so a package reference or class name is strong evidence.

| Identifier in the code | Platform it points to |
| --- | --- |
| `Anthropic.Vertex` | Claude Models on Google Cloud (Google managed) |
| `AnthropicGoogleCloudClient` | Claude Models on Google Cloud (Anthropic managed), beta client |
| `AnthropicBedrockMantleClient` | Amazon Bedrock, `bedrock-mantle` endpoint |
| `AnthropicBedrockClient` | Amazon Bedrock, `bedrock-runtime` endpoint (`InvokeModel` API) |
| `AnthropicFoundryClient` | Microsoft Foundry |

A package name alone sometimes leaves the question open. Both Bedrock clients ship in `Anthropic.Bedrock`, so the class decides which endpoint is in use. Finding `MantleAwsClientOptions` indicates `bedrock-mantle`, but that config object is optional, and its absence rules nothing out.

Google Cloud is split by package instead. The Google-managed offering uses `Anthropic.Vertex`, while the Anthropic-managed one uses `Anthropic.GoogleCloud`. With the latter, look for the workspace in two places: `WorkspaceId` on a `GoogleCloudClientOptions` value, which is optional, or the `ANTHROPIC_GOOGLE_CLOUD_WORKSPACE_ID` environment variable.

Credential helpers supply further clues. `AnthropicBedrockCredentialsHelper.FromEnv()` goes with `AnthropicBedrockClient`, and `DefaultAnthropicFoundryCredentials.FromEnv()` goes with `AnthropicFoundryClient` from the `Anthropic.Foundry` package. Each of those two clients accepts explicit credentials as an alternative, so a project may contain neither helper call.